**One course that runs from API access to agents**

A developer who wants to study the Claude API topic by topic can follow a single course that starts with accessing Claude through the API. It continues with evaluating prompts, prompt engineering techniques, tool use, Retrieval Augmented Generation (RAG) and agentic search, and the features of Claude. Later modules take up the Model Context Protocol, Anthropic apps (Claude Code and computer use), and agents and workflows, with a final assessment at the end. Claude Academy (academy.claude.com) offers this course under the title "Building with the Claude API".